**Q: We received goods in December but the vendor hasn't billed us. How does the journal-entry skill in Anthropic's finance plugin handle that?**

That case is an accounts payable accrual, the `ap-accrual` type in the journal-entry skill (anthropics/knowledge-work-plugins). It covers goods or services received but not invoiced by period end. The skill tells Claude to identify those items and calculate the accrual amounts from purchase order (PO) receipts, contracts or estimates. The debit goes to expense accounts, or to asset accounts for capitalizable items, and the credit goes to accrued liabilities. For December 2024 the request would be:

```
/je ap-accrual 2024-12
```

A qualified financial professional should review the entry before posting, as the skill states.